**Q: Is it fine for our authorization server to match MCP redirect URIs loosely, say by prefix or domain?**

Loose matching doesn't satisfy the rule. The Model Context Protocol (MCP) authorization specification, version 2026-07-28, says that authorization servers MUST validate exact redirect URIs against pre-registered values. The client has a companion obligation: MCP clients MUST have their redirect URIs registered with the authorization server. A redirect URI is the address that the user agent is sent to during the authorization flow. Both requirements guard against open redirection, an attack in which someone crafts a malicious redirect URI to direct users to a phishing site. Compare the full URI in the request with the registered values and require an exact match.